Where does the shared key go? A developer is wiring up a Python host process for a crossword-setting agent and has the credential for the whole environment in hand.

With self-hosted sandboxes in Claude Managed Agents (beta), the Python SDK poller on the host uses the environment key in two places: as `auth_token` on the client and as `environment_key` on the poller.

```python
import os
from anthropic import AsyncAnthropic

async def main() -> None:
    environment_key = os.environ["ANTHROPIC_ENVIRONMENT_KEY"]
    environment_id = os.environ["ANTHROPIC_ENVIRONMENT_ID"]
    async with AsyncAnthropic(auth_token=environment_key) as client:
        async for work in client.beta.environments.work.poller(
            environment_id=environment_id,
            environment_key=environment_key,
            auto_stop=False,
        ):
            await launch_container(work)
```

The `async for` loop yields each claimed work item, and `launch_container` is the developer's own function that starts a sandbox for it. The key goes no further than this host process. It gives access to every session in the environment, so it is never forwarded into the sandbox, whose worker authenticates with the work item's secret instead.